Assuming that a library is already installed is a mistake in an Agent Skill. An instruction like "Use the pdf library to process the file" makes that assumption and never says which package is meant. The better version opens with "Install required package: `pip install pypdf`" and follows it with Python code:

```python
from pypdf import PdfReader
reader = PdfReader("file.pdf")
```

Note that Skills running through the Claude API can't install packages at runtime, while Skills on claude.ai can. The principle at work is being explicit about dependencies.